**Getting rid of a plugin you stopped trusting**

Stopping an untrusted Claude Code plugin takes two actions: uninstalling it from the shell, and then restarting every open Claude Code session, since those sessions still run it. The uninstall has to target the scope used at installation, given with `--scope`. If dependencies were installed automatically and none of your other plugins need them, the optional `--prune` flag clears those too. The command for the first action is:

```bash
claude plugin uninstall <plugin> --scope <scope>
```